**`allowManagedHooksOnly` (Claude Code setting)**

`allowManagedHooksOnly` restricts which hooks Claude Code executes to the hooks that your organization deploys. The key takes a Boolean, and its scope is managed settings only, meaning the settings an organization deploys rather than a user, project or local settings file. It is unset by default. While it is unset, or set to `false`, Claude Code runs hooks from every settings scope and from every plugin. An administrator turns the restriction on in `managed-settings.json`:

```json
{
  "allowManagedHooksOnly": true
}
```